Priya has written a small Model Context Protocol (MCP) server that looks up bus timetables. Each time she wants to know whether a tool returns the right stops, she loads the server into a chat application and phrases questions until the tool fires. It takes minutes per attempt and tells her little.

The MCP Inspector is the tool to reach for first. It is an interactive testing UI that does not depend on one transport: it connects to servers running over stdio or over Streamable HTTP. From it, Priya can invoke her server's tools, prompts and resources directly, and she can watch the stream of notifications the server sends. MCP offers two other debugging aids, server logging and the developer tools of MCP clients, but the Inspector is the recommended first stop ahead of both.